The owner of a small fabrication business is training his nephew to price custom work and wants a checklist of everything a job's cost has to account for, so nothing gets forgotten.

In Anthropic's Claude for Manufacturing plugin, the quote-build skill builds a quote's cost from seven lines:

1. **Material**: quantity × price, plus a scrap allowance.
2. **Labor**: setup plus run hours per operation, × the labor rate.
3. **Machine and burden**: machine time × a rate covering the machine's cost of ownership.
4. **Setup**: the one-time cost of preparing a machine, amortized across the quantity.
5. **Outside processing**: heat treat, plating or coating done by a vendor.
6. **Tooling**: fixtures or dies.
7. **Margin**: applied on top, always as its own line.

Each of the seven carries its source and its assumption.